To keep Claude Code from guessing at how a team works, Anthropic recommends telling it the process in advance. Three items to write down are how code must be tested, what format commit messages follow, and which approval steps apply, if any. With these known from the start, Anthropic says, Claude shapes its work around the team's real process. The place for them is CLAUDE.md, as described in "Using CLAUDE.md files: Customizing Claude Code for your codebase" (November 25, 2025).